The Claude apps gateway is one of the deployment options for Claude Code. It is a self-hosted gateway, meaning the organization runs it itself. Its role is to add IdP (identity provider) sign-in in front of the organization's cloud provider or in front of the Anthropic API.